Having searched only the Python files for `curl`, an engineer at a recycling hauler marks a pickup-schedule folder for Claude as offline. The search was too narrow twice over. The folder is an Agent Skill, and an enterprise review looks for network access in the written instructions as well as in the scripts, using a longer list of patterns:

```
http
requests.get
urllib
curl
fetch
```

Running the full list over `SKILL.md`, the referenced markdown files and the scripts might turn up a web address in a plain sentence or a `urllib` call in a helper. Network access patterns are rated High concern as a potential data exfiltration vector. For each external URL found, the engineer confirms that it points to an expected domain, such as the scheduling site the team already knows, before approving deployment.